With the cluster-creation form half filled in, an engineer at a bakery chain stops to check which options the production-planning agent will need, since it runs shell commands in pods on Google Kubernetes Engine (GKE).

Self-hosted Claude Managed Agents needs Kubernetes 1.30 or later, plus three capabilities that each map to a GKE feature:

* The Agent Sandbox controller, which on GKE is the Agent Sandbox add-on.
* Nodes that run gVisor, which on GKE means a GKE Sandbox node pool.
* A network plugin that enforces NetworkPolicy, which on GKE is Dataplane V2 or Calico.

All three belong on the cluster before the two Helm charts from the release archive are installed. If the bakery later picks another kind of cluster, the install steps stay the same, but the cluster prerequisites and a few chart values differ.